List Plugin Installation Settings, part of Anthropic's organization Plugins API, returns the installation settings of a Plugin that the organization owns. Installation settings state which members of the organization the Plugin is for. Results are ordered by creation time, with the most recently created setting at the top. The request is a GET on the Plugin's `installation_settings` path:

```
GET /v1/organizations/plugins/{plugin_id}/installation_settings
```